Iteration and refinement reached a weekday peak of 87.9% and stood at 81.4% on Saturday in a sample of Claude.ai conversations taken January 20–26, 2026. It was one of some behaviors whose Saturday rate was slightly lower, a gap suggesting that casual and purposeful use differ modestly. None of the days deviated in a meaningful structural way. Anthropic reported these rates in the AI Fluency Index, its study of AI collaboration skills.